A code review may show a request builder that only ever appends messages, while the tools still differ from one request to the next because they come from an unpinned MCP tool list. A proxy, or different bytes served at a URL, can likewise shift what reaches the Claude API. On Claude Mythos 5.1 and other preserved-thinking models, replayed `thinking` blocks must match the system prompt, tools and messages that preceded them. Before concluding that nothing needs migrating, a developer therefore checks for these indirect changes.